**My MCP server answers at `/mcp` and its route is named `docs`. What address does claude.ai need to reach it through the tunnel?**

For a Claude Enterprise MCP tunnel, the connector URL has three parts in this order: the route name, the tunnel domain, and the server's path. The tunnel domain is shown on the tunnel's page in claude.ai. If it were `abc123.tunnel.anthropic.com`, your URL would be:

```
https://docs.abc123.tunnel.anthropic.com/mcp
```

Here `docs` is the route name, `abc123.tunnel.anthropic.com` is the tunnel domain, and `/mcp` is the path. Replace the domain with your own tunnel's value. Each MCP server gets one custom connector with its own URL, and an Owner enters that URL when adding the connector in claude.ai.